# Questions about wrapper scripts and auto mode's server-side review in self-hosted Claude Code

These answers concern Claude Code self-hosted environments, in public beta on Team and Enterprise plans. On v2.1.341 or later (runner and session), the runner logs an `auto mode server check` line reporting whether auto mode's server-side classifier review reached a session. Its wording can change in any release. A wrapper script is your own per-session script on the runner, used for jobs such as minting session credentials.

**Can my wrapper script turn the review off?**
It is one of the places `CLAUDE_CODE_AUTO_MODE_SERVER` may be set, along with the runner's environment variables and the `env` setting. When the check line ends `off reason=variable_off`, remove the variable where it is set. If a proxy or gateway was your reason for turning it off, have that proxy or gateway pass the review through first.

**Should I edit the whole fleet right away?**
No. Take the variable out on your test runner first, restart that runner, and repeat the test in a new session.

**The check line never appears. What in the wrapper should I inspect?**
Confirm that the script keeps file descriptor 3 attached.

**Does the runner warn me about wrapper mistakes?**
Look for a `[runner:warn]` line containing `Claude Code started without`. It means that your wrapper script or `command` hook dropped a variable or file descriptor that the runner passes, or that it started an older Claude Code. Follow the advice printed on the line.

**Why can't I find that warning under my test session's ID?**
It can appear under the ID of an earlier session. Search the log from the time the runner last started instead of filtering by one session.